**The AI Companion endpoint inventory in the Zoom plugin**

Anthropic's knowledge-work-plugins repository on GitHub holds a Zoom plugin under `partner-built/zoom-plugin`. It is a Claude plugin for planning, building, and debugging Zoom integrations. One of its skills, rest-api, carries a reference file named `ai-companion.md`, which describes itself as the "Authoritative endpoint inventory for AI Companion."

The file is a mirror rather than an independent compilation. It reflects the official Zoom API Hub OpenAPI document for the AI Companion product area, an OpenAPI document being a machine-readable description of an API's endpoints. The methods and paths that the file lists are generated from the `paths` object of the official Zoom API Hub. As its canonical source, the reference names this OpenAPI JSON:

```
https://developers.zoom.us/api-hub/ai-companion/methods/endpoints.json
```

The inventory itself is very small. A coverage table in the file counts three things, and each count is one:

| Metric | Value |
|---|---|
| Endpoint operations | 1 |
| Path templates | 1 |
| Tags | 1 |

An endpoint operation pairs an HTTP method with a path. A path template is a path that may contain placeholders in braces, and a tag is a label that groups operations. According to the reference, the only tag in the Zoom AI Companion API is Archive, and the API's sole operation sits under it.